**When account skills reach Claude Code, and how to stop them**

About every 10 minutes, Claude Code (v2.1.273 or later) checks your Claude account for changes to enabled skills, after a first sync at the start of the session. Nothing travels back, because your account is only read and never altered by this process. API key sign-ins and cloud providers such as Amazon Bedrock are excluded from it. If you're signed in with your Claude account and would rather keep those skills (workflow and knowledge packages) out of the terminal, open your Claude Code settings and set `syncClaudeAiSkills` to `false`.